Four kinds of items attached to a Zoom user are managed through APIs listed under one classic OAuth scope: assistants, schedulers, profile pictures and Virtual Background files. Assistants can be added, or deleted singly or together. Schedulers can be deleted one at a time or as a group. Profile pictures and Virtual Background files can each be uploaded and deleted. The Zoom plugin for Claude in anthropics/knowledge-work-plugins places these APIs under `user:write`, described as "View and manage your user information".